A supply chain analyst reads hundreds of trade articles and lists four chores he would like help with. He needs to spot the companies and people mentioned, record how they are connected, merge different spellings of one firm's name, and get a short description of each firm.

Those chores line up with the four classical knowledge graph construction tasks for which the Knowledge Graph Construction with Claude guide uses Claude. Named entity recognition finds the names in the text. Relation extraction pulls out the links between them. Entity resolution decides when separate mentions refer to the same thing. Entity summarization produces a description of each entity.

The guide sits in Anthropic's claude-cookbooks GitHub repository under `capabilities/knowledge_graph`. The analyst can open `guide.ipynb`, the main tutorial notebook, to learn how Claude is used for all four tasks on unstructured text.